**Async tools in Claude Managed Agents**

An agent in a Claude Managed Agents session normally does one thing at a time around its tools: once it has made tool calls, it does nothing else until those calls have results. Async tools change that behavior. In a session that has them, the agent can continue its work and reply to your messages while calls are still running.

The feature belongs to the session and is chosen when the session is created. With the Python SDK, the choice is one field:

```python
session = client.beta.sessions.create(
    agent=AGENT_ID,
    environment_id=ENVIRONMENT_ID,
    async_tools={"type": "enabled"},
)
```

There is no later switch. A session update can neither enable nor disable async tools, so a session keeps the mode it started with. Leaving the field out is equivalent to sending `{"type": "disabled"}`. Sending `null` is not a way to ask for the default; the API answers it with a 400 error.

One setting governs most of the threads in the session. It applies to the primary thread, to subagents and to the threads of workflow runs, and calls from any of them that wait on you appear on the session stream as they come. Two kinds of thread fall outside it: an advisor's thread and the thread of an outcome evaluation.

The name also appears in the Messages API, where it refers to a different feature. A Messages API application itself tells the model that a call is still running and sends the result later. In Managed Agents the server takes on that job, and a call receives at most one result.